A real-estate firm has an internal settings screen where staff adjust the instructions for a listing-writing assistant. The developer wants a save to succeed only if nobody changed the assistant since the screen loaded, and is about to build a lock table.

Claude Managed Agents offers this check on the update call. An agent is a stored, versioned configuration, and `POST /v1/agents/{id}` takes an optional `version` field:

- **Supplied** (must be >= 1): optimistic concurrency, meaning nothing is locked but the update is refused with a 409 if the number doesn't match the agent's current version.
- **Omitted**: the update applies unconditionally.

Supplying it is the recommended default and fits interactive callers such as this screen. The screen reads `.version` from `GET /v1/agents/{id}` when it loads and sends that number as `version` when the user saves.